Fullest context is the first thing to look for when several sources hold the same information and one version has to be preferred. Authority comes next, so an official doc outranks chat. Recency is third, and for information that evolves, the latest update wins. This three-step order is the deduplication priority that Claude is told to follow in the knowledge-synthesis skill, part of Anthropic's enterprise-search plugin.